# Local machine and agent container in "Ship Your First Managed Agent": a comparison

The "Ship Your First Managed Agent" workshop in anthropics/cwc-workshops involves both the participant's machine and a session on Claude Managed Agents. Its CLAUDE.md, the project file that Claude Code follows, records what belongs where.

**On the local machine**

- The dashboard starts with `streamlit run app.py`, and its chat panel shows which of the four parts are on.
- Custom tools execute here, in `handle_tool()`.
- The workshop was tested with `anthropic==0.116.0`. When a call shape in a stub comment conflicts with a newer SDK, Claude Code is told to report the conflict and not guess.
- `python cleanup.py` deletes and archives resources safely, so Claude Code is told not to do either through the API itself.

**In the session and its container**

- The log is mounted at `/mnt/session/uploads/app.log`.
- Memory stores are attached at the moment the session is created, and not afterwards.
- Files that the agent produces under `/mnt/session/outputs/` become visible a few seconds after the turn ends, through this call:

```python
files.list(scope_id=session_id)
```

**What passes between them.** In a multiagent session, a custom tool call made by a sub-agent arrives on the session stream with `session_thread_id` set. It is answered like any other custom tool call.

**What must not pass between them.** The API key may not be placed in a prompt, an event or a resource. The file also forbids Claude Code to print, log or paste it.